For three years, a landscaping crew's jobs have lived in one spreadsheet that the office manager, Henrik, emails around every Monday. Copies multiply, and nobody is sure which one is current. He would like everyone working in a single place.

One stated use of Macaly Cloud, a plugin in the Claude marketplace, is turning a spreadsheet or a business process into a web app that a team can use together. The plugin's listing even supplies wording for the request: "Turn this spreadsheet into a shared app for my team." Henrik can ask Claude exactly that about his job sheet. Because the plugin connects Claude to hosting and databases, Claude can create the app, save its data in a database, and publish it at a URL for the crew. A business process qualifies as a starting point too, so a spreadsheet is only one option.